**I only handle board matters. Will the corporate-legal plugin make me sit through M&A questions and upload diligence documents?**

It shouldn't. The cold-start-interview skill in the corporate-legal plugin of Anthropic's claude-for-legal repository tells Claude not to assume that all modules (M&A, Board & Secretary, Public Company, Entity Management) are active. Claude is to ask first and interview only for the ones that are live; the skill notes that a deal-only attorney doesn't need public company governance setup. The same rule covers documents. The diligence request list and the issues memo are to be requested only if M&A is active, because a board-only attorney doesn't need to provide diligence documents.